**The PR Review Toolkit: six reviewers in one plugin**

The PR Review Toolkit, installed under the name pr-review-toolkit, is a plugin in Anthropic's claude-plugins-official repository on GitHub. It divides the review of a pull request (PR) among 6 specialized agents, each of which concentrates on one aspect of code quality. Together they cover code comments, test coverage, error handling, type design, code quality and code simplification. A developer can call on one agent for a targeted review or use several together for a comprehensive analysis of a PR.

The agents are named comment-analyzer, pr-test-analyzer, silent-failure-hunter, type-design-analyzer, code-reviewer and code-simplifier.

The last of these, code-simplifier, deals with simplification and refactoring. It looks at how clear and readable the code is, at complexity and nesting that are not needed, at redundant code and abstractions, at consistency with project standards, and at code that is overly compact or clever. It preserves functionality while it improves structure and maintainability. The times to use it are after writing or modifying code, after the code has passed review, and when the code works but feels complex.

An explicit request is not always required. The plugin's README states that Claude may use the agents proactively, based on context. It lists four pairings: code-reviewer after code has been written, comment-analyzer after documentation has been added, type-design-analyzer after types have been added, and multiple agents, as appropriate, before a PR is created.